A user choosing which hookify rules to toggle sees each rule's name and present state together, as in "require-tests (currently enabled)". Each label comes with a short description drawn from the rule's message or pattern, such as "Requires tests before stopping". The label template is `{rule-name} (currently {enabled|disabled})`, and it is the option format that the configure command of Anthropic's hookify plugin specifies for its selection prompt.